Making a second edit won't buy extra time when a change to a live Sign in with Claude OAuth app (beta) is waiting on Anthropic, because the clock doesn't start over. Two outcomes leave the app open to test users alone. One is that Anthropic declines the change. The other is that the change is still unapproved once 14 days have passed.